Month-end totals from a podcast-research tool's cost tracker come out lower than the bill. The tracker adds `usage.input_tokens` and `usage.output_tokens` from each response, and the gap appeared once long sessions began being summarized automatically.

Those sessions use threshold compaction, a beta feature of the Claude Messages API (header `compact-2026-01-12`). Its summary step is billed, but the two top-level fields leave it out: they total only the non-compaction iterations. The complete record is `usage.iterations`.

Take a response with a `compaction` iteration of 180,000 input and 3,500 output tokens, then a `message` iteration of 23,000 and 1,000. The top level shows 23,000 and 1,000. The request actually consumed 203,000 input and 4,500 output tokens. For cost tracking or usage audits, add up every entry in `usage.iterations`.